# Trademark, trespass and nuisance in the claim-chart element templates

The claim-chart skill, part of the litigation-legal plugin in Anthropic's claude-for-legal GitHub repository, keeps a file of element templates. An element is one component of a claim or defense, and each template lists the elements that evidence is mapped against. The templates call themselves "a baseline, not an authority": the controlling pattern jury instruction or statute always controls.

For trademark infringement under Lanham Act § 32 / § 43(a), the template cites 15 U.S.C. §§ 1114, 1125(a) and gives three elements. The plaintiff owns a valid, protectable mark, the defendant used a similar mark in commerce, and confusion is likely among relevant consumers. Registration aids the ownership element but is not required for § 43(a). A caveat warns that the multi-factor likelihood-of-confusion test varies by circuit, naming Sleekcraft, Polaroid and du Pont among others. Patent infringement is routed to the skill's patent mode.

Two templates appear under the property heading, and both rest on the Restatement (Second) of Torts. Trespass to land, from § 158, also has three elements: the plaintiff possesses the land, the defendant intentionally entered or caused a thing to enter, and the entry was without consent or privilege. Private nuisance, from § 821D, has four. The plaintiff has an interest in the use and enjoyment of land, that use and enjoyment suffers substantial and unreasonable interference, the defendant's intentional or negligent conduct caused it, and there are damages.

The two property lists differ in specific ways. Trespass starts from possession and names intentional entry, while nuisance starts from use and enjoyment and reaches negligent as well as intentional conduct. Damages is a listed element of nuisance and does not appear in the trespass baseline.